**Moving a pinned project to Opus 4.7**

Rafael's document-review agent has its dependencies pinned, and the Claude Agent SDK for TypeScript sits at version 0.2.105. His manager asks him to try the agent on Opus 4.7, and he assumes that only the model selection has to change.

The SDK version matters too. Opus 4.7 became available with version 0.2.111 of the Claude Agent SDK for TypeScript, and the release notes for 0.2.111 stated that this SDK version was required to use the model. An installation at 0.2.105 predates that release, so Rafael has to upgrade before he selects Opus 4.7.

If his project passes `options.env`, he should check it while upgrading. Version 0.2.111 made that option overlay the inherited `process.env`, and version 0.2.113 returned it to replacing `process.env`.